**Troubleshooting: a customer can't complete Linked billing approval**

*Context.* Linked billing, a feature of the beta Claude Platform OAuth service, lets a customer pay through its own Claude organization for Claude usage in your product. Linking begins when someone at the customer's company clicks the "Link your Claude organization" button. Your back end then redirects the browser to Claude's approval page on `auth.claude.com`, where that person signs in and approves your OAuth app, your product's registration with Anthropic.

*Symptom.* The person starts the flow but is unable to link the organization.

*Check the person's role.* Approval requires the Admin role or the Billing role in the customer's Claude organization. Anyone who lacks both can't approve, so ask the customer to have a person with one of those roles go through the flow.

*Check whether the app is live.* Before your app goes live, linking is limited to its test users. If you are still testing, add the test customer's approver as a test user and try again. Both conditions apply at that stage: the approver needs a qualifying role and also needs to be a test user. The intended build order is to set up the app, link and bill a test customer, and then test and publish the app.

*A related question.* Support teams may be asked whether approval has to be repeated. A customer approves the app one time. The resulting connection, which binds the customer's Claude organization to your app, remains in place until you or the customer end it.